Over an afternoon, a genealogy research agent fetches dozens of census transcripts and scanned certificates through its tools. Most are useless once read, so the developer wrote a function that blanks any tool output older than ten turns.

On Claude models with preserved thinking, that function does damage. Clearing or shortening something already sent makes the thinking after it invalid, and the request can get a 400 error from the prefix check.

Context editing, a beta feature of the Claude API, is the supported way to clear old tool results later in a conversation, including any images inside them. The developer removes the blanking function and leaves the stored history as it was sent. The request then includes `context_management` with an edit whose type is `clear_tool_uses_20250919`, and carries the beta header `context-management-2025-06-27`.

Scans that are too big from the outset should be downscaled before they are first sent.